**Q: Does my computer need to be on for a Claude scheduled task to fire? And where do I see what it did?**

It depends on where the task runs.

- **In the cloud:** it runs on schedule even when your computer is asleep or Claude Desktop is closed. It works with your connectors and the files saved to your Claude account.
- **With your computer:** if the task uses a folder or has **Require this computer** on, it runs only while the computer is awake and Claude Desktop is open.

Either way, each scheduled task runs as its own session, and you review its results as you would any other task.